**Q: Do I need to add our credentials and repos to Claude Tag channel by channel, or is there some hierarchy?**

There's a hierarchy. Claude Tag, the Slack integration in beta on Team and Enterprise plans, takes credentials and repository access at three levels, and each level inherits the permissions and memory of the one above it.

- **Organization-wide:** credentials and repositories that apply everywhere Claude Tag is installed.
- **Workspace:** access for every public channel in a Slack workspace, inheriting organization-wide permissions and memory.
- **Private channel:** extra credentials or repositories added to what the workspace already grants.

A repository that should be reachable everywhere can therefore be set at the organization-wide level. Only a Primary Owner or Owner can set up this access; the Admin role can't.